A policy error from `/plugin marketplace add` in Claude Code, raised for a GitHub Enterprise Server (GHES) URL, means the organization has restricted marketplace sources. Ask your admin to add a `hostPattern` entry for the GHES hostname in managed settings, the organization-wide policy configuration. GHES support applies to Team and Enterprise plans. The entry looks like this:

```json
{
  "strictKnownMarketplaces": [
    {
      "source": "hostPattern",
      "hostPattern": "^github\\.example\\.com$"
    }
  ]
}
```